# Exercise: put these rollback tasks in order

**Setting.** A self-hosted Claude Managed Agents deployment uses workload authorization grants (WAG, in beta), so its servers trade a signed JWT for an OAuth token on each agent's behalf, guided by `wag` vault credentials. The operator is rolling back to an older release that also has grants, and will restore a backup. Since that backup, the team changed the signing key, deleted a vault and stopped one agent's access.

**Tasks.**

- A. Put the `wag` credential and authorization server hosts back in the settings.
- B. Start the old release.
- C. Edit the old release's files to repeat the key change and removed access, and keep those hosts out of the `mcp` lists and `CMA_MCP__ALLOWED_HOSTNAMES`.
- D. Set `agent_identity.wag` and replace missing or changed credentials.
- E. Delete the vault again and stop the agent again.

**Answer.** C precedes B, and A follows both D and E, as in C, B, D, E, A.

C goes before B because the older files can reinstate access that was removed and an earlier signing key. If B fails because some other setting lists the hosts, remove them there, with any entry that becomes empty.

D follows the usual procedure for giving an agent access: declare the MCP server on the agent, have the authorization server allow the agent, add the credential and check the response.

E is needed because of the restore. Every deletion made after the backup is repeated, and any earlier stop of an agent's access is carried out again.

A waits until D and E are finished, and it covers every setting from which hosts were removed.